**Q: How does the MCP schema represent arbitrary nested JSON, like lists inside maps inside lists?**

With three types that refer to one another. In the Model Context Protocol (MCP) 2026-07-28 schema, `JSONArray` is an array of `JSONValue` items, and `JSONObject` is a map from string keys to `JSONValue` values:

```ts
type JSONArray = JSONValue[];
type JSONObject = { [key: string]: JSONValue };
type JSONValue =
  | string | number | boolean | null
  | JSONObject | JSONArray;
```

Because a `JSONValue` can itself be a `JSONObject` or a `JSONArray`, the definitions are recursive: an array can hold objects, and an object's values can be arrays. The keys of a `JSONObject` are always strings.